Before launch, the tester for a bike-share rebalancing agent stores the string `not-a-real-key` as the station-data key, expecting the save to be refused. It succeeds, and she files a bug.

This is the intended behavior in Claude Managed Agents. A vault, the store that holds an agent's credentials, keeps each credential exactly as provided and does not validate it until session runtime. The rule covers every credential type, both MCP and environment-variable.

Her test belongs one step later. She should create a session with the vault in `vault_ids` and give the agent a task that calls the station-data service. The bad key then surfaces as an authentication error or a downstream error during the session. That error is emitted, but it does not block the session from continuing, so the test must look for the emitted error and cannot rely on the run stopping.